**Resolving reconciliation gaps in Claude Code**

For reconciliation gap resolution in a blockchain accounting workflow, Claude Code users can turn to a skill that generates a standalone HTML dashboard headed "Reconciliation Gaps". That skill ships inside the TRES Finance plugin, which appears under `tres-finance-plugin/` in the anthropics/claude-plugins-community repository on GitHub. Its folder sits at `skills/tres-recon-gaps/`, and the skill's name is tres-recon-gaps.